A game developer has finished a research task and wants the helper agent in her Claude Code agent team to stop. In the tool result of one session she finds this refusal:

```text
Only a teammate can approve a shutdown request, and this session is not running as one. Nothing was sent. To shut down a teammate, send that teammate a shutdown_request message. The teammate is the one that approves it.
```

Shutting down a teammate takes two parties. Someone sends the teammate a `shutdown_request` message, and the teammate itself approves it. Claude Code refused here because a shutdown approval came from a session that isn't running as a teammate. The refusal had no side effects: nothing was sent and nothing shut down. The way forward is a `shutdown_request` addressed to the teammate.